**I'm writing error handling for our Claude Tag integration. Which kinds of requests can fail because a Bundle already has too many domains?**

Only a create request returns that error. In the beta Claude Tag organization API the code is `domain_limit_exceeded`, it has HTTP status 400, and it means the Bundle holds as many Bundle Domains as it can. Your handler for this code therefore belongs on the create path. The details object, `BetaDomainLimitExceededErrorDetails`, has a single field:

```json
{"error_code": "domain_limit_exceeded"}
```

Keep it distinct from `bundle_limit_exceeded`, another 400 error, which means the organization has reached the limit on Bundles.